**Reaching a local dev server by name inside srt**

Suppose `myapp.test` points to a local server through `/etc/hosts`. Anthropic Sandbox Runtime (srt) permits it once both the name and the address are in `allowedDomains`, as in `["myapp.test", "127.0.0.1:3000"]`. Reaching the address by name grants nothing that the literal entry does not, so srt offers no separate exception list. The exemption holds only for that port, and an IP literal in `deniedDomains` overrides it. For `localhost` and `.localhost` names, only loopback or an allow-listed literal is a valid result. These rules belong to srt's resolved-address check, which skips allowlist entries that are themselves IP literals.